An e-commerce catalog team wants its Claude Managed Agents agent to fan out across many helper agents when a supplier uploads a huge batch of listings, but to handle small batches alone. They also want a progress panel for these big jobs.

Dynamic workflows cover this, in beta with the `managed-agents-2026-04-01` beta header. A workflow is a program, written by the agent, that runs many agents in phases and combines their results; the server runs it in the background as a workflow run. Setup has three parts.

First, set the agent's `multiagent` field:

```json
{"type": "multiagent_20261001", "workflows": {"type": "enabled"}}
```

Second, tell the agent in its system prompt when to start a run, for example: "Start a workflow run when a batch has hundreds of listings." Third, feed the progress panel from the `workflow_run.*` events on the session's event stream.